`anthropic.MessageBatchCancelParams` is the params struct that goes with a cancel call in the Claude Go SDK's Message Batches service. Message Batches run Messages API requests asynchronously at 50% of standard prices, and `client.Messages.Batches.Cancel` is the method that cancels one. The struct takes the third position, after the context and the batch ID. It is required even with no fields set, so callers write it as an empty literal.

```go
canceled, err := client.Messages.Batches.Cancel(ctx, batch.ID, anthropic.MessageBatchCancelParams{})
if err != nil {
    log.Fatal(err)
}
fmt.Println(canceled.ProcessingStatus)
```